Archiving a memory store can't be undone, according to the Anthropic Terraform provider's documentation for the `anthropic_beta_memory_stores` data source. An archived store can't be attached to new sessions. Its memories can't be created or updated, and the store itself can't be updated either. Some operations remain available: you can still read and delete its memories, redact their versions, and delete the store.